Alerts bound for a firm's security operations team can be enriched and triaged by agents, and Claude also joins security teams in three kinds of exercise: red-team, blue-team, and purple-team. Both uses are reported by Anthropic in the chapter on engineering, data, and security in its guide "The AI investment firm."